**Contract work before and after Spellbook: a comparison**

Anthropic's case study of Spellbook, a legal AI company whose agents run on Claude, contrasts manual contract work with the way Spellbook's customers work now.

| | Before large language models | With Spellbook |
|---|---|---|
| Method | Lawyers read every line by hand. | Agents spot issues and revise the document. |
| Time per agreement | One agreement could take 10 hours. | It takes about one hour, a 10x cut. |

CEO and co-founder Scott Stevenson recalled lawyers reviewing 50-page contracts in Microsoft Word, hunting for issues and mistakes, editing manually, and copying and pasting between agreements. At a top firm where a partner bills $1,000 an hour, those 10 hours could make a single agreement a $10,000 document. Stevenson's view is that "AI is really good at issue spotting, and humans are not very good at it," and he said, "No one could have built this before large language models."

Volume adds to the load, since in-house legal teams see thousands of contracts every year. Several Spellbook features work beyond a single document:

- **Playbooks** record how an in-house team reviews master service agreements and NDAs, including what it negotiates and what it concedes. Spellbook's agents then apply that standard to every contract that follows.
- **Spellbook Associate** makes complex edits across many documents at once, so that one changed term ripples correctly through an entire deal.
- **Library and repository features** index a firm's contracts and the questions it always asks of them. A team holding 10,000 signed agreements can find exactly which ones to re-evaluate when the law changes.